The Anthropic CLI (`ant`) resolves credentials in a fixed order, and the first match wins:

1. `ANTHROPIC_API_KEY` or `--api-key-stdin`
2. `ANTHROPIC_AUTH_TOKEN` or `--auth-token-stdin`
3. The profile named by `--profile` or `ANTHROPIC_PROFILE`
4. Workload Identity Federation env vars
5. Claude Models on Google Cloud (Anthropic managed) settings
6. Claude Platform on AWS settings
7. Microsoft Foundry settings (`ant` 2.6.0 or later)
8. Amazon Bedrock settings (`ant` 2.15.0 or later)
9. The active or default profile on disk

From `ant` 2.17.0, `--profile` makes a request ignore the environment variables in steps 1 and 2.